Session archiving comes last when you want a session's dynamic workflow activity (beta) to stop for good in self-hosted Claude Managed Agents. Ending runs is not enough, because the session's agent remains able to start another one. The order is: end the session's workflow runs with `end-run <session-id> --all`, save any files that you need, and then archive the session.